**Q: All my positive test prompts for my Agent Skill sound alike. How should I mix them up?**

Should-trigger eval queries, the prompts labeled as ones that ought to activate the skill, test whether your description captures the skill's scope. Vary them along four axes:

- **Phrasing:** make some formal, some casual, and some with typos or abbreviations.
- **Explicitness:** have some name the domain ("analyze this CSV") and others describe the need without naming it ("my boss wants a chart from this data file").
- **Detail:** put terse prompts, like "analyze my sales CSV and make a chart", next to context-heavy ones with file paths, column names and backstory.
- **Complexity:** change the number of steps and decision points from one query to the next.